A developer of an invoice-extraction agent wrote retry code that resends the whole conversation and strips old cache marks whenever the server has lost the chat. He asks whether the library he already uses covers this.

For message threads, a beta of the Claude Messages API (header `message-threads-2026-08-12`), the SDK thread helper does. When a continue request returns `thread_not_found`, the helper sends the replay, a new create request holding the full conversation, once on its own. It also omits the `cache_control` breakpoints of earlier turns.

One case still needs his attention. On models later than Claude 5.5, a response that doesn't match a schema can stop with `schema_enforcement_failed`, and the helper's replay can include that response. It should be left out. If the helper's params end with that `assistant` message, he removes it from `messages` before creating the new thread.